A failed save, or Anthropic Human Review staying on, can result from skipping one storage setting while turning on Enterprise Frontier Safeguards (beta) for a Claude Platform on AWS workspace. The setting is easy to skip because the Claude Console can label it optional, yet the feature needs a bucket selected in it. It controls where Anthropic delivers Transcripts and Safety Cases for your team to read, and its name is **Safety Case and Transcript storage**.